**Q: I've always assumed Claude Code is only used on small projects and prototypes, not in real enterprise production. True?**

That assumption is mistaken, according to Anthropic. Its May 14, 2026 article "How Claude Code works in large codebases" reported that Claude Code was running in production across multi-million-line monorepos, decades-old legacy systems, distributed architectures spanning dozens of repositories, and organizations with thousands of developers. Anthropic also acknowledged that these environments present challenges that smaller, simpler codebases don't. It gave two examples: build commands that differ across every subdirectory, and legacy code spread across folders with no shared root.